Directory sync (SCIM) in Claude for Government places members on seat tiers through group mappings, each of which links a directory group to a seat tier. Release 2026.10.23.2 changed how it chooses among several matches: it began using the directory group order. A member who belongs to more than one mapped group gets the seat tier of the highest group. Because of this change, some members could move to a different seat tier.